Why does every upload in the shipyard's project timeline read "untitled"? The developer is copying `filename` and `title` from the Compliance API Activity Feed, Claude Platform's log of organization activity. As of September 24, 2026, those two fields on file, project document, and artifact activities are always `null`, an empty string, or absent, and that covers activities recorded earlier too.

The name takes a second request. Take the `claude_file_*`, `claude_proj_doc_*`, or `claude_artifact_version_*` ID from the activity and pass it to the matching Compliance API metadata endpoint, authenticating with a Compliance Access Key that holds the `read:compliance_user_data` scope.

Two cases stay unresolved, so the timeline needs a placeholder label for them: the file, document, or artifact has already been deleted, or the activity carries no such ID.